Key Takeaways is the middle part of the slide produced by the S&P Global funding-digest skill. It holds 3–5 one-line takeaways about recent funding rounds, left-aligned. Each line begins with the relevant company logo, kept small at about 0.35" tall. If no logo is available, a gray circle with the company initial in white stands in, and the circle is not colored. Valuation context is included where available, as in "at a $5B post-money valuation". Down-round or negative takeaways may carry a small red dot prefix; otherwise no color is used.